A financial analyst who writes some Python lets Claude enlarge parts of dense sales charts before answering. He sees only the final reply and would like a running log of which regions Claude looked at along the way.

The tool runner in the Anthropic Python SDK, part of the beta namespace, can be iterated message by message. The Claude Cookbook zoom-tool notebook creates it with `max_tokens=8192` and `max_iterations=20`, then loops with `for message in runner:`. Tool calls are the content blocks whose `type` is `"tool_use"`, and each has a `name` and an `input`.

```python
runner = client.beta.messages.tool_runner(
    model=model,
    max_tokens=8192,
    tools=[zoom],
    messages=messages,
    max_iterations=20,
)
for message in runner:
    called = [block for block in message.content if block.type == "tool_use"]
    for block in called:
        print(f"[Tool] {block.name}({block.input})")
```

In this code `zoom` is a function decorated with `@beta_tool` that crops and magnifies a region, so each printed line shows the pixel coordinates that Claude requested.